Nineteen models on the Claude API can run your tools from code they write in a code execution container. They are Claude Haiku 5.5; Claude Sonnet 4.6, 5, 5.5 and 5.6; Claude Opus 4.5, 4.6, 4.7, 4.8, 5, 5.5 and 5.6; Claude Fable 5, 5.1 and 5.2; and Claude Mythos Preview, Mythos 5, Mythos 5.1 and Mythos 5.2. The feature these models share is programmatic tool calling, used through the Messages API.